**A colleague insists that paying for Claude's fast mode is the only way to get long answers finished sooner. True?**

It isn't. A Claude API task's time is approximately:

> task time = calls × time to first token + output tokens ÷ output speed + everything else

Fast mode is a latency lever that costs money, and it acts on the middle term. Producing fewer output tokens moves that same term and adds no cost. Thinking tokens count as output whether or not they are displayed.

Put fast mode's price beside its measured gain on your workload, and consider shorter output as the alternative. "Adds no cost" refers to dollars only: trimming output can change the answers, so it needs an eval showing that quality held and a timing showing that the wait fell, just as fast mode does.